**We have no rechallenge data for this participant's adverse event, so I assume we can't rate it "Probably Related" under the clinical-trial-protocol skill's NIH/FDA template?**

You still can. In the five-category example scale of the template from Anthropic's clinical-trial-protocol skill, rechallenge information is not required for "Probably Related". The category calls for evidence suggesting a causal relationship, with the influence of other factors unlikely. The event, including an abnormal laboratory test result, occurs within a reasonable time after the study intervention is administered, is unlikely to be attributed to concurrent disease or other drugs or chemicals, and follows a clinically reasonable response on withdrawal of the intervention, known as dechallenge.